A finance director at a mid-sized distributor wants staff to stop sending her basic questions about revenue and customer counts. The numbers already live in the company's business systems, but few people know how to pull them out.

Coefficient SuperAgent, listed in the Claude marketplace, is aimed at this kind of gap. Its listing calls it "the data agent built for everyone." It answers questions about a company's business data, such as pipeline, revenue and customers, and it draws those answers from the systems the company already uses. For the finance director, this means a colleague could ask SuperAgent in Claude about revenue or customers and get an answer taken from the company's existing systems.